Some tools in the Claude API arrive with their input format already fixed inside the model, which leaves the developer with no JSON Schema to write and no means of altering the accepted inputs. Shell access and file editing work this way. The tools that provide them, the bash tool and the text editor tool, are called Anthropic-defined, schema-less tools. A request identifies each one by its `type` and `name`. Adding the `input_schema` field that a user-defined tool would need is a mistake for these two tools, and it should be left out.